# How to Prepare a Linux Meeting SDK Bot for Zoom

The partner-built Zoom plugin for Claude, kept in the GitHub repository anthropics/knowledge-work-plugins, has a guide called Meeting SDK Bot (Linux) under its meeting-sdk skill. It covers resilient bots that join Zoom meetings as visible participants. These steps gather what it asks for before the bot runs.

1. **Install the SDK.** The guide requires Zoom Meeting SDK v5.15+ for Linux.
2. **Obtain SDK credentials.** You need Meeting SDK JWT credentials, consisting of an SDK Key and Secret.
3. **Set up REST access.** Either a Server-to-Server OAuth app or an OAuth app provides access to the Zoom REST API.
4. **Grant scopes.** Add `meeting:read` and `user:read`. Add `meeting:write` as an option if the bot will trigger meetings.
5. **Turn on the Raw Data entitlement.** The setting is at Admin → Account Settings → Meeting → "Allow access to raw data".
6. **Use the two required plugin skills.** `zoom-rest-api` gets the meeting schedule and retrieves the OBF token, which lets the bot join "on behalf of" a user. `zoom-meeting-sdk` (Linux) joins the meeting, controls recording and accesses raw media.
7. **Put retry settings in the environment.** For production the guide recommends environment variables. Its C++ `loadConfig()` function replaces a default whenever the matching variable is present:

```bash
export BOT_JOIN_RETRY_ATTEMPTS=10
export BOT_JOIN_RETRY_INTERVAL_MS=30000  # 30s
export BOT_RECONNECT_MAX_ATTEMPTS=5
export BOT_RECONNECT_BASE_DELAY_MS=1000  # 1s
```

Those four values are the guide's example for a high-priority production bot with aggressive retries.